A bike shop's repair-advice chat calls Claude from PHP through a provider that offers no server-side switch to a backup model. The developer wants declined requests retried automatically and asks for a checklist of what to wire up.

Client-side refusal fallback in the Anthropic PHP SDK has two parts, and both use `requestOptions`. First, the client receives a `RefusalFallbackMiddleware`, which makes the SDK retry `->beta->messages` calls. Second, each conversation's `BetaFallbackState` object is passed under `fallbackState`. Both classes live in `Anthropic\Lib\Middleware`.

```php
// Part 1: given to the client as requestOptions
$clientOptions = ['middleware' => [new RefusalFallbackMiddleware([['model' => 'claude-opus-4-8']])]];

// Part 2: one state object per conversation, passed as requestOptions
$state = new BetaFallbackState();
$conversationOptions = ['fallbackState' => $state];
```

The string `claude-opus-4-8` must be written as that provider's model ID. On `MantleClient` and `Foundry\Client`, this setup does not apply, and the retry is hand-written.